**Q: Aren't dictation and voice mode in Claude just two names for the same thing?**

They are separate features. Dictation turns your speech into text, which lets you enter a prompt by speaking instead of using the keyboard. Voice mode, which is in beta on all plans, is a full two-way conversation: you speak to Claude, and Claude speaks back.

Pick dictation when you only want to avoid typing your prompt. Pick voice mode when you also want to hear Claude's answers, such as while doing chores. In the Claude mobile app, the voice mode icon is the sound wave symbol next to the microphone icon in the text input field. Availability differs as well: Claude Cowork and Claude Code offer dictation but not voice mode.